**I always assumed that if Claude refuses, I don't pay, since I got nothing usable. Is that true?**

No, not as a general rule. On the Claude API, a refusal is a response that a safety classifier ended with `stop_reason: "refusal"`, and it can come either before any output or partway through the answer.

A refusal that lands partway through is billed, even though you should discard the partial output. For a refusal that comes before any output, billing depends on the category, the policy area reported in `stop_details.category`. Some categories are billed in that case too, so an empty `content` array doesn't prove that the request was free. Budget for mid-response refusals as a cost, and log the category for the early ones.